Capacity planning changes when a customer stops using their own Claude API key in your product: their traffic now runs in your organization and falls under your rate limits. Your data terms cover it too. Four things on the customer's side don't follow the requests: their IP allowlist, their zero data retention, their CMEK (customer-managed encryption keys) and their BAA (business associate agreement). This is how Linked billing works in the Claude Platform OAuth beta, even though the customer pays for the requests.